Claude Managed Agents is, in Anthropic's description, ideal for long-running complex work that spans many systems. Anthropic offers three hypothetical examples. A manufacturer could build an agent to move a decades-old system to a modern language while its engineers review the changes. A financial services firm could have an agent test controls ahead of an audit and report what needs fixing. A software company could build an agent into its own product, such as a project management tool whose agent drafts a campaign brief from a project's tasks and files and then returns it for review.